`cache_miss_reason` is the value the Claude API returned to explain a prompt cache miss under cache diagnostics, a beta released on May 13, 2026. It identified where the cached prefix of the prompt diverged from the previous turn. Two things had to be on the Messages request for the API to report it: the `cache-diagnosis-2026-04-07` beta header and a `diagnostics.previous_message_id` value.

```json
{
  "diagnostics": {
    "previous_message_id": "<previous message ID>"
  }
}
```